Understanding how different systems connect had long been difficult at Brex because of its complex monorepo, a shared repository built with Kotlin and Bazel. Andy Reed recalled design meetings where people discussed how something should work "but nobody really understands how the sausage was made." What Anthropic's October 30, 2025 article calls perhaps the most significant unexpected benefit addressed this: an "oracle" for questions on codebase functionality, serving as the company's knowledge repository. That oracle was Claude Code, Anthropic's agentic coding solution.